**Can Claude Code actually drive a browser? I'd like it to click through my web app instead of me describing bugs to it.**

It can, through its integration with the Claude in Chrome browser extension. Once the extension is connected, Claude Code gains browser automation, and you can use it from either the Claude Code CLI or the Claude Code VS Code extension. Typical jobs are testing a web app, debugging with the page's console logs, filling in forms automatically, and extracting data from web pages.

For your case, start a CLI session with `claude --chrome` and ask Claude to work through your app. You need a direct Anthropic plan (Pro, Max, Ultra, Team, or Enterprise), a `/login` sign-in, and extension version 1.0.36 or later.